**root-cause-capa, Step 4: ranking and tests**

Step 4 of the root-cause-capa skill in Anthropic's Claude for Manufacturing plugin ranks the candidate causal chains by evidential strength. Each candidate has a *Confirm* test, saying what would confirm it, and a *Kill* test, saying what would rule it out. The two sit on separate lines and are never merged into something like "confirm or kill by re-measuring". Where two candidates are supported equally, both are presented, because a stated tie is a real finding and it names the test that would settle it.